With one afternoon to let Claude reach a film festival's screening-schedule MCP server, a volunteer developer wants the whole job laid out in order. His host has no OIDC identity provider, so he follows the manual Docker Compose install of MCP tunnels on Claude Platform, a research preview feature. It starts from a tunnel created in the Claude Console and needs `openssl` 1.1.1 or later.

1. Copy the tunnel token and domain from the Console.
2. Run `mkdir -p mcp-tunnel/{data,config}`, then generate a certificate authority (CA) and a server certificate with `openssl`.
3. Register the CA certificate in the Console.
4. Write the proxy settings to `config/mcp-proxy.yaml`.
5. Write `docker-compose.yaml` with just `cloudflared` and `mcp-proxy`, optionally adding the sample MCP server.
6. Start the containers with `docker compose up -d`.

No `setup` service appears anywhere in this flow.